A finance-minded organization owner at a public works agency keeps a close eye on spending in Claude for Government. He told his fellow administrators to save up their portal questions and bring them to a weekly meeting, because he assumed that every question put to the built-in assistant would draw down the organization's balance.

That rationing isn't needed. The assistant is Ask Claude, a panel in the Claude for Government admin portal where administrators ask about the product and about their own deployment. Asking Claude in this panel doesn't use the organization's credits. An administrator can ask what a setting does on Monday, check who is near a usage limit on Tuesday, and follow up as questions arise, and none of those questions in the Ask Claude panel spend the organization's credits.